To spot response fields that her typed code doesn't know about, the developer of a hiking-route describer converts each Claude reply to JSON and compares the keys against a hand-kept list. The list keeps going stale.

Responses in the Anthropic Python SDK are Pydantic models, and undocumented properties remain available on them as extra fields. `response.model_extra` returns all of those extra fields as a dict, which replaces her comparison. Once she knows a property's name, she can read it as an attribute, in the form `response.unknown_prop`, where `unknown_prop` stands for the real name.

```python
from anthropic import Anthropic

client = Anthropic()

response = client.messages.create(
    model="claude-opus-5-6",
    max_tokens=1024,
    messages=[{"role": "user", "content": "Describe a ridge walk."}],
)

print(response.model_extra)
```